A release of MCP tunnels in Claude Enterprise comes with version and digest information, and the Releases topic is where both are recorded. That topic is a list of versions and digests. The task of upgrading from one release to another falls under a different topic, Migration, which also covers leaving the research preview of MCP tunnels.